A channel shared across Slack Enterprise Grid workspaces is a case where Claude Tag API results can differ from Claude's behavior. In such a channel, Claude might use only the Slack defaults, the organization-wide values set in claude.ai, whatever settings the API returns for the channel. An audit shouldn't treat the returned channel or workspace values as certain there. The Claude Tag API is in beta and is available to Claude Enterprise organizations only.